**Code tab sessions that stop starting after a desktop update**

When local sessions in the Claude desktop app's Code tab fail to start following an app update, one cause is a version ceiling. The update can bring the app's own copy of Claude Code past the limit an organization set with the managed setting `requiredMaximumVersion`. Administrators on macOS and Windows can hold that copy in place by switching off auto-updates for the desktop app. This doesn't cover Microsoft Store installs, because the Store goes on updating an app obtained from it.